**Bumped the token version, but setup never ran**

An operator increments `tunnel.tokenVersion`, runs a plain Helm upgrade, and finds that setup did not execute. That is expected for a Claude Platform MCP tunnel (research preview) using programmatic access: upgrades re-run the setup component only on demand. There is also no API token to clean up afterward, as authentication goes through Workload Identity Federation. The missing piece is `--set setup.force=true`:

```bash
helm upgrade mcp-tunnel \
  oci://us-docker.pkg.dev/anthropic-public-registry/charts/mcp-tunnel \
  --version 2.1.0 \
  -n mcp-tunnel \
  -f values.yaml \
  --set setup.force=true
```